Before a call with a client or a counterparty, a financial team may want a brief put together in advance. Anthropic has shipped an agent template for Claude that assembles these briefs, and its name is Meeting preparer. It is among the five research and client coverage templates within Anthropic's ten pre-built finance agent reference architectures, and analysts review and approve what it produces.